Tomasz, a data engineer at a logistics firm, asks a model to grade his warehouse assistant's answers. The grades come back as loose paragraphs, and he reads each one by hand to decide whether it meant pass or fail.

A structured verdict solves this, and the Claude Cookbook guide "Retrieval augmented generation" (July 2, 2024) shows one. In its end-to-end evaluation, Claude 3.5 Sonnet acted as judge, comparing a Generated Answer with a reference Correct Answer, and returned XML:

```xml
<content>
<explanation>...</explanation>
<is_correct>true</is_correct>
</content>
```

The reasoning came first, inside `<explanation>`, and the verdict followed in `<is_correct>`. Tomasz can tally `<is_correct>` values with a script and open the explanation when a grade surprises him. XML parsing can still fail: the recorded run logged a mismatched tag error on one verdict.